# Glossary: what comes back from an advisor consultation

These terms describe responses from the Claude API advisor tool, a beta server-side tool enabled with the header `anthropic-beta: advisor-tool-2026-03-01`.

**Executor.** The model named in the request's top-level `model`. It generates most of the tokens.

**Advisor.** The model named in the `model` field of the tool definition. The executor consults it for planning in the middle of generation.

**`advisor_tool_result`.** The response block that reports a consultation. Its type is the same for every advisor model and every outcome, so it tells code where to look and nothing about what happened. Code branches on the type of the block's `content`, which is one of the next three entries.

**`advisor_result`.** A successful consultation in plaintext, as Claude Opus 4.8 returns it. The advice is in `text`, next to a `stop_reason`.

**`advisor_redacted_result`.** A successful consultation in encrypted form. It has `encrypted_content`, which an application keeps for replay and cannot read, and it also has a `stop_reason`. Twelve advisors answer this way: Claude Opus 5.6, 5.5 and 5; Claude Fable 5.2, 5.1 and 5; Claude Mythos 5.2, 5.1 and 5; Claude Sonnet 5.6 and 5.5; and Claude Haiku 5.5.

**`advisor_tool_result_error`.** A failed consultation. In place of advice and `stop_reason` it carries `error_code`.

**`error_code`.** One of seven values: `max_uses_exceeded`, `prompt_too_long`, `too_many_requests`, `overloaded`, `unavailable`, `execution_time_exceeded` or `model_not_found`. The first means that the request went past the tool's optional `max_uses` cap on consultations.

**Invalid pairing.** An executor and an advisor that may not be combined. This case has no `error_code`, because the request itself fails with `400 invalid_request_error`.